Lena edits short videos for a crystal seller. In the creator's photo there is a crystal in the woman's mouth, and the next shot needs her mouth empty. The change seems large enough that Lena assumes the whole picture must be rebuilt.

The QuickDesign skill treats this as a significant state change and tells Claude to still try an edit-style prompt on `nano-banana-2` if possible, one that alters the existing photo, labelled `@Image1`:

```
Edit @Image1: change her mouth to closed and relaxed (no crystal).
```

Compose-style wording, which asks the model to render a new frame inspired by the photo, is held in reserve. Claude escalates to it only if `nano-banana-2` refuses to honor the edit. The skill's reason is that composing loses the selfie's lighting, grain and lo-fi character, which UGC ads, made to look like a real creator's post, depend on.